A 400 error follows when a Claude Managed Agents (beta) agent is barred from defining its own delegates and its roster, `subagents.predefined_agents`, has no agent in it. By default, on the `multiagent_20261001` type, the agent may delegate both to roster members and to agents of its own definition. The second ability is governed by `subagents.inline_agents`, which starts as `{"type": "enabled"}`. A valid way to turn it off, with at least one agent in place of the dots, is:

```text
subagents: {"type": "enabled", "predefined_agents": [...], "inline_agents": {"type": "disabled"}}
```